**If a Claude model supports effort, how can I tell whether the `max` level in particular is on offer?**

Check the per-level entry. The Claude Models API reports effort support in two ways: overall, as `capabilities.effort.supported`, and separately for individual levels. The path `capabilities.effort.max.supported` tells you whether effort `max` is available on that model, and there are matching entries for `low`, `medium` and `high`. With the Anthropic Python SDK:

```python
m = client.models.retrieve("claude-opus-4-8")
if caps := m.capabilities:
    caps.effort.supported        # effort overall
    caps.effort.max.supported    # effort: max
    caps.effort.low.supported    # effort: low
```

For Claude Opus 4.8, the response marks effort overall, `low` and `max` as supported.